To keep its database tidy, a property manager's tenant chat saves only the text of each reply and rebuilds the history from those strings. Its requests use server-side fallback, a Claude Messages API beta that reruns a refused request on another model. After a handover, the reply includes a `fallback` block marking where one model passed to the next, and a text-only history drops it.

The assistant turn should go back with that block in place, and later requests keep both the beta and `fallbacks`. In Python:

```python
client = anthropic.Anthropic()
messages = [{"role": "user", "content": "How do I reset my smart lock?"}]

first = client.beta.messages.create(
    model="claude-opus-5-6",
    max_tokens=1024,
    fallbacks="default",
    messages=messages,
    betas=["server-side-fallback-2026-07-01"],
)

messages.append({"role": "assistant", "content": first.content})
messages.append({"role": "user", "content": "What if the keypad is dead?"})

second = client.beta.messages.create(
    model="claude-opus-5-6",
    max_tokens=1024,
    fallbacks="default",
    messages=messages,
    betas=["server-side-fallback-2026-07-01"],
)
```

Streaming has an exception. If the first model had already written part of a streamed response, certain blocks must be left out; Anthropic's "Send the turn back" guidance lists them.